**Protecting stored state behind an MCP tool**

When a Model Context Protocol (MCP) server keeps something like a shopping cart across tool calls, access to it runs through an identifier. Servers without authentication should create that identifier with enough entropy, such as a UUIDv4, and limit how long it lives, since there it unavoidably acts as a bearer token. Servers with authentication should treat it only as a name rather than a capability, and check on each call that the caller is authorized for it. The non-normative tool design guidance of MCP version 2026-07-28 calls this identifier a handle.